Using Claude Code's auto mode on Amazon Bedrock, Google Cloud's Agent Platform, Microsoft Foundry, or a signed-in Claude apps gateway session takes no enabling variable today, since every provider offers it by default. From v2.1.158 through v2.1.206 an opt-in was required on those providers: `CLAUDE_CODE_ENABLE_AUTO_MODE` set to `1`. Current releases tolerate that variable for backward compatibility, but setting it has no effect.